**Placing three AWS credential values in a review notices call**

Three AWS credential values go into a curl request that lists Anthropic's compliance review notices on Claude Platform on AWS: the access key ID, the secret access key and the session token. The first two travel as one colon-separated pair, and the third travels in an HTTP header. For the beta List Review Notices endpoint (`GET /v1/compliance/review/notices`), the pair is given as `--user "$AWS_ACCESS_KEY_ID:$AWS_SECRET_ACCESS_KEY"`, and the token is sent with `-H "x-amz-security-token: $AWS_SESSION_TOKEN"`.